Sofia leaves several coding tasks running unattended while she reviews designs. Two things used to annoy her: opening one of those tasks after a tool update meant a long wait, and she wanted finished tasks gone from her list for good.

Both complaints concern background agents in Claude Code and the agents view that lists them. Claude Code 2.1.206 (July 9, 2026) made background agents upgrade to a new version in the background right after a Claude Code update, instead of paying for a slow stale-session upgrade at the moment the user attaches.

The same release changed Ctrl+X in the agents view so that it permanently removes a completed session, and deleted background jobs stay deleted. Sofia opens the view with `claude agents`, selects a completed session and presses Ctrl+X. Because the removal is permanent, she first checks that she has the right row.